**Code checks under async tools: their reach**

Code checks, such as refusing an unapproved payment or accepting only listed payees, hold firm against tool output in an application that uses async tools on the Claude Messages API. No text in a result gets past them. Their limit lies inside the permitted set: injected text in tool output can still affect which approved step Claude takes, which listed value it selects, and the moment at which it acts.